**Telling Claude Code where a plugin's components are kept**

When a Claude Code plugin stores components in locations of the author's choosing, the manifest (`plugin.json`) names each location. A referenced path that is missing from the plugin directory makes validation fail. Extra skills in `./extra-skills/` are declared with `skills`, a review agent file with `agents`, a hooks file with `hooks`, an LSP file with `lspServers`, and a styles folder with `outputStyles`. Themes and monitors are nested under `experimental`.

```json
"skills": ["./extra-skills/"],
"agents": ["./agents/reviewer.md"],
"hooks": "./config/extra-hooks.json",
"lspServers": "./.lsp.json",
"outputStyles": "./styles/",
"experimental": {
  "themes": "./themes/",
  "monitors": "./config/monitors.json"
}
```